# Reply to a Product Lead: "Can We Just Turn On Fast Mode?"

Dana,

You asked whether fast mode would fix the slow finishes in our Claude API report generator. It might. Fast mode is switched on through the `speed` field of a request. Of the latency levers that involve a tradeoff (the others are effort, model choice, thinking off and limits on the longest task), it is the one to consider first. The same model keeps doing the work, so we would pay for faster output in dollars and give up no capability.

It also has competition that adds no cost. Claude produces output token by token, and thinking tokens take time just as visible text does, so each token left unwritten brings the finish closer. We can cut tokens by specifying an output shape or by lowering effort, the setting that controls how many tokens the model spends. Both act on the same part of the wait, and both need our eval, the scored set of test tasks, as much as fast mode does. Lower effort trades some capability for its fewer tokens.

My plan:

1. Read the current Fast Mode documentation for what it speeds up, what the price multiplier applies to, and what it can't be combined with.
2. Time it on our own report workload.
3. Count its cost against the cost limit you set.
4. Report its result next to what the no-cost changes achieve by themselves.

You will then see how many seconds the extra money buys.